**One character decides how many service accounts qualify**

Whether a Kubernetes federation rule for the Claude API covers a single service account or a whole namespace depends on a final asterisk. Ending the pattern in `*`, as in `system:serviceaccount:inference:*`, makes it a prefix match, which is appropriate only if every service account in `inference` should map to the same Anthropic service account. To restrict Workload Identity Federation to one identity, drop the asterisk and spell out both namespace and name, for example `system:serviceaccount:inference:inference-worker`. The value goes in `subject_prefix` inside the rule's `match` block.